**Q: The Claude for Government wizard says there are no seats to distribute. Am I stuck?**

No, you can keep going. When the Seats and spend caps step of the Claude for Government tenant setup wizard reports that there are no seats to distribute, continue to the next step.

There is a follow-up task, though. In this situation each organization needs a seat tier of its own before its members can use Claude. A seat tier sets each person's spend limits. Until an organization has its own tier, its members can't use Claude.